Anyone hoping to feed several images, an audio file or a video clip into a Seedance 2.0 generation through the QuickDesign CLI should know that one variant has no place for them. It offers no `image_urls[]`, `audio_urls[]` or `video_urls[]` arrays and is limited to one `--image`. The QuickDesign skill's model card records this limit for the image-to-video model, whose slug is `seedance-2.0-i2v`.